A consultant who sets up automations for several small manufacturers is comparing tools. He wants to know what support comes in the box: help getting connected, guidance for building, and some way to keep lessons from past mistakes.

Automation Anywhere Code, a plugin listed in the Claude marketplace, includes three such things according to its listing: guided onboarding, a build playbook, and a self-improving learnings log.

The guided onboarding is a one-time-per-machine setup that connects the plugin's "build" skill to a real Automation Anywhere Control Room tenant. The build playbook comes with the plugin, whose main work is building solutions from plain-language requests or a design document (PDD or SDD). On the learning side, the plugin's "improve" skill reviews, records and shares what the plugin has learned from real work, such as the errors it hit and their true causes.